**Q: I develop on a MacBook. Anything Mac-specific to know before I start a self-hosted Managed Agents worker locally?**

macOS is a supported host for self-hosted workers in Claude Managed Agents (beta), with two differences to plan for.

First, the worker's `bash` tool runs `/bin/bash`, which on macOS is the system Bash 3.2. Commands that the agent runs through that tool use this version.

Second, the macOS root volume is read-only, so `mkdir` can't create `/workspace`. Give the worker a working directory you can write to, such as a `workspace` folder in your home directory. With the `ant` CLI and the environment ID and key already set as environment variables:

```bash
mkdir -p ~/workspace
ant beta:worker poll --workdir ~/workspace
```

Using memory stores on macOS also requires preparing the host first.